An engineer who has just started the containers that connect a private Model Context Protocol (MCP) server to claude.ai may reach for `curl` or paste the address into a browser. Neither is the right check, because nothing except Claude can send requests to that address. The test has to come from Claude itself, after an Owner adds the connector under **Organization settings > Connectors**. This restriction applies to the tunnel domain, such as `abc123.tunnel.anthropic.com`, that each MCP tunnel in Claude Enterprise has.